**Why your account identifier may be missing from a grant**

You told a customer to use `acme-prod` for their account, yet a decoded JWT from Claude Managed Agents doesn't contain it. In workload authorization grants, which are in beta, that identifier is present only if the customer's credential includes it. The same holds for the configured scope: a credential without one yields no such value. The account identifier's claim is `aud_tenant`, and the scope's claim is `scope`. A server that relies on `aud_tenant` should reject grants lacking it.